# Briefing: Claude Code Fixes for Linux, JetBrains IDEs and Large Codebases

Four fixes from the troubleshooting guide in Anthropic's `anthropics/claude-code-monitoring-guide` repository concern the developer's machine and project rather than the metrics pipeline.

**Global installs on Linux.** When `npm install -g` fails with permission errors, the guide moves npm's prefix, its location for global packages, to a user-writable directory. Save the current packages with `npm list -g --depth=0 > ~/npm-global-packages.txt`, then run `mkdir -p ~/.npm-global` and `npm config set prefix ~/.npm-global`. The new `bin` directory goes on PATH in `~/.bashrc`, or in `~/.zshrc` for zsh, before Claude Code is installed:

```bash
echo 'export PATH=~/.npm-global/bin:$PATH' >> ~/.bashrc
source ~/.bashrc
npm install -g @anthropic-ai/claude-code
```

**Automatic updates.** A Claude Code installation that cannot update itself has two options: apply the user-writable prefix fix just described, or turn the auto-updater off.

```bash
export DISABLE_AUTOUPDATER=1
```

**The ESC key.** Users of JetBrains IDEs (IntelliJ, PyCharm) can fix a non-working ESC key by removing the "Switch focus to Editor" shortcut. It is reached through Settings → Tools → Terminal, by clicking "Configure terminal keybindings".

**Memory on big projects.** Where Claude Code consumes excessive resources on a large codebase, the guide lists three measures. The `/compact` command, used regularly, reduces context size. Closing and restarting between major tasks is the second measure. The third is adding build directories such as `node_modules/`, `dist/`, `build/` and `.next/` to `.gitignore`.